Some calls to the search tool on Priya's Model Context Protocol (MCP) server finish instantly, while others scan a huge archive for minutes. Her workaround was an extra argument that callers set to ask for background mode, but callers rarely know in advance which searches will be slow.

MCP Tasks puts that decision on the server. In this extension for asynchronous operations, the server chooses for each request whether to create a task, meaning a durable handle that the client polls. The client opts in once through the `io.modelcontextprotocol/tasks` extension capability, and neither a per-tool warmup nor a per-request flag is needed, so Priya can drop her argument.

The client takes on one obligation in return: it must handle whichever result shape arrives. A quick search comes back as the ordinary final result, and a slow one may come back as a `CreateTaskResult` marked `resultType: "task"`.